The back end of a recipe-video app runs on Google Cloud, and its developer is configuring the token it will present when viewers log in with Claude accounts. The token request asks who the token is meant for, and he is about to guess a value.

Signing in with Claude (beta) supplies that value. On the OAuth app's **Client authentication** tab in the Claude Console, he selects the identity provider, sets which tokens match, and clicks **Save**. The tab then displays the **Expected audience**.

His identity provider must issue the client assertions, the short-lived JWTs proving that requests to `auth.claude.com` come from the app, with exactly that audience in their `aud` claim. He copies the displayed value into the provider's configuration without altering it.